A veterinary clinic's assistant already had a custom tool named `find` for looking up pets in its own records. After the developer added web browsing so Claude could check a supplier's site, some requests meant for the webpage began hitting the pet database.

The router keyed on `name` only. The browser use tool (`browser_toolset_20260801`) gives Claude member tools, one of which is also called `find`, and a custom tool in the same request is allowed to share a member's name. What separates them is `toolset_name`, which is `"browser"` on every browser member call. Dispatch on the pair (`toolset_name`, `name`), as in this Python SDK sketch, where both handlers are the clinic's own functions:

```python
for block in response.content:
    if block.type != "tool_use":
        continue
    if block.toolset_name == "browser":
        content = handle_browser_action(block.name, block.input)
    else:
        content = handle_custom_tool(block.name, block.input)
```

Results for the browser calls echo `"toolset_name": "browser"`.